**Claude is going the wrong direction in the desktop app. Do I have to wait until it's done?**

No, you can redirect Claude at any point during a session in the Code tab of the Claude desktop app, the tab that holds Claude Code. You have two options. Clicking the stop button interrupts Claude immediately. Typing a correction in the prompt box and pressing **Enter** sends your message without stopping the action that is running.

Use the stop button when you want the current work to halt right away. Use the typed correction when the running action can continue and you only need to steer, for example with "Put the new tests next to the existing ones."